CMEK setup on Claude Enterprise, which puts data under a customer-managed encryption key, calls for a team review beforehand. Anthropic lists features that turn off or change in CMEK organizations, such as Claude Code on the web and response ratings, but the list is not exhaustive. Beta and research preview features carry an added warning: CMEK might not cover them, and they can break.